**Where Claude Code and Computer Use get their context**

Claude Code and Computer Use obtain context directly from the environment by interacting with it through tools. They do not depend on detailed prompts or on RAG (retrieval-augmented generation) processes to learn about the situation. Claude Code reads files to understand a codebase, and Computer Use receives screenshots that show the current state of an interface.